Smoke tests for a bike-share status chatbot on Claude Platform began failing with 503 errors just after its workspace, which had no bucket before, was pointed at the company's Amazon S3 bucket. The on-call engineer wonders whether to roll back.

A wait is expected here, even when setup succeeded. The change moved the workspace to customer-owned storage, the Enterprise Frontier Safeguards (EFS, in beta) feature that keeps Sealed Safety Data in the customer's own bucket. For a workspace with no bucket, the change usually takes effect within 10 minutes, but it can take longer.

On Claude Platform, if Messages API requests to the workspace return a 503 error with the code `storage_not_ready`, try again in a minute. The point to escalate is 4 hours after the change: if no new objects have appeared under `slab/` or `safeguards-data/slab/` by then, contact the Anthropic account team.